Consider a 1075x1520 page sent to a standard-resolution-tier Claude model, which processes it at 924x1307. If your rescaling code assumes the high-resolution limits (2576 edge, 4784 tokens), it concludes that the page was never resized, and a point returned at (462, 653.5) stays there when it belongs at (537.5, 760.0). Nothing fails or warns you, and all other rescaled points are displaced too. The cause is a resolution tier mismatch: the limits used to recover the resized dimensions must be those of the model you called through the Claude API.